The usual 1-minute indexing lag of the Compliance API Activity Feed is not an upper bound for Security posture activities. Any of them can become queryable later, carrying a `created_at` that already lies in the past. An integration that only advances, whether from a cursor or from a rising `created_at.gte`, never sees such an activity. Each run should instead re-read a fixed look-back window of 4 hours and drop whatever it has stored already.